Two jobs are on Hamid's list this morning. He is a sales analyst, and the first is a one-off personal task that needs tools he connected to his own claude.ai account. The second is a running investigation into pipeline numbers that his manager will probably want to see, and that a colleague may take over.

With Claude Tag in Slack, these go to different places. The first belongs in a one-to-one direct message (DM). Pick a DM for personal tasks on your own connections, or for data that shouldn't run through a shared channel connection.

The second belongs in his own Slack channel, one with just him and Claude. Pick that for standing work and for anything you might later hand off or show someone. The channel uses admin-set connections, keeps channel memory, and leaves a thread ready to pass to a teammate.